# Self-test: predicting MCP tool use

Each question assumes a Messages API request to `claude-opus-5-6` that uses the MCP connector, the beta feature for attaching remote Model Context Protocol (MCP) servers. Answer before reading on.

**1. A Jira server is attached. The user types "search Jira for open bugs." Is a tool called?**
Yes. The request maps explicitly to a tool's described capability, which is the condition under which Claude calls an MCP tool.

**2. Same server, but the user asks "what's blocking the release?" and never mentions Jira.**
A tool call is still expected. The mapping between request and capability may be implicit.

**3. A Notion server is attached, and the question is "how do Notion databases work?"**
No tool is called. This is general knowledge about the connected service, and Claude answers it directly.

**4. The Notion user then asks "what's in my Projects database?"**
This question triggers the tool.

**5. Can the Jira and Notion servers be attached to one request?**
They can. The connector accepts multiple MCP servers in a single request.

**6. One tool produces a chart. Is the integration limited to text?**
It is not. The connector can get images from MCP tools, with charts and screenshots as examples.

**7. A server also offers MCP features other than tools. Are those reachable?**
No. Only tool calls are currently supported out of the MCP specification's feature set.

**8. How would you change how readily Claude reaches for these tools?**
Steer it through the system prompt.